When a spend-limit increase request is approved automatically and sets a member's own per-user limit, the effective spend limit report links back to that request. On `GET /v1/organizations/spend_limits/effective` (beta Claude API, Claude Enterprise only), the request's `slir_...` tagged ID appears as `spend_limit_increase_request_id` within the row's `auto_raise` object, which belongs to the limit that `spend_limit_id` identifies. Rows whose `source` type is anything other than `user`, and per-user limits without an automatic raise, show `auto_raise` as `null`.